**Different eval results on two machines**

The same Claude Code plugin eval suite can give one outcome on a machine an administrator controls and another on a machine nobody manages. Administrator policy can account for the gap: although `claude plugin eval` (available from v2.1.269) isolates each run from your personal and project configuration, it keeps enforcing any restrictions deployed to the machine through managed settings.